A learner studying tool use with Claude can follow a sequence of six lessons that opens with "Tool use overview" and continues with "Your first simple tool". Third is "Forcing JSON with tool use", and fourth is "The complete tool use workflow". "Tool choice" comes fifth, and the sixth and final lesson is "Building a chatbot with multiple tools". This sequence makes up Anthropic's tool use course, published in the anthropics/courses GitHub repository.